Someone who only wants the `/comps`, `/dcf` and `/earnings` slash commands and the data connectors, without a full agent, can install a vertical plugin on its own. Vertical plugins group skills, commands and connectors by financial-services vertical. They sit alongside the other component type, named agents that run a workflow end to end and come as both a Cowork plugin and a Claude Managed Agent template for `/v1/agents`. Both types belong to Anthropic's Claude for Financial Services repository, `anthropics/financial-services`.